**What does the "weekly digest" in Anthropic's Cowork starter webinar actually contain?**

In "Building your first workflow with Cowork", the weekly digest is a personal digest that pulls together three things for the week: the user's priorities, calendar and updates. Attendees build it with Cowork during a live, hands-on portion of the 45-minute webinar, starting from scratch while Anthropic's Customer Success Team walks them through it. The digest serves as the example first workflow for the session. The webinar also covers turning that digest into a scheduled task so that it runs automatically every week.